Backoff retries of the Claude API unlink endpoint, `POST /v1/user_profiles/{id}/unlink`, can recover from a `503`, which signals that only some connections might have ended. Two limits apply. The repeat works only within a day of the first request. It also ends any connection that the customer made in the meantime, whereas a revocation request to `auth.claude.com` for each `connection_id` stored before the failure leaves such a connection alone. The endpoint serves Linked billing in Claude Platform OAuth, which is in beta.